A company selling contract-drafting software deploys to whichever cloud each customer prefers. Its platform lead wants one way to see Claude calls in monitoring, and dreads building a separate logging shim for every cloud.

OpenTelemetry tracing with the Anthropic SDK covers this, and its status is stable on each of these platforms:

- Claude API
- Amazon Bedrock
- Amazon Bedrock (bedrock-runtime)
- Claude Platform on AWS
- Claude Models on Google Cloud (Anthropic managed)
- Claude Models on Google Cloud (Google managed)
- Microsoft Foundry

The SDK can emit a span, a record of one operation, for each request it sends and each tool use that its tool runner runs. The spans originate in the application, and the application's OpenTelemetry exporter forwards them to the observability platform. For each deployment, the team installs the latest Anthropic SDK and registers a tracer provider, the object that creates spans.